A failing automatic check can outweigh a person's statement when Security posture results are read through the Compliance API. In claude.ai Security posture, automatic controls are rated by comparing the current value with the recommended value, and people can also attest to them. If someone has attested that such a control is in place (`completed`) but the comparison still fails, the current-results endpoint lists the control's result as `failed`.